Claude Duet is a proactive agent whose core functionality was built around work. During the research preview, it isn't quite as strong at personal errands, such as booking tickets. Work jobs are the kind it was designed for, like drafting replies to waiting emails, preparing a brief before a meeting, or drafting reminders for overdue invoices.